Opportunity sizing comes before any diff from the analyzer, the subagent that reads train-split transcripts when a Claude-powered app is hill-climbed against a fixed eval. The analyzer reports two quantities: the number of train cases that show the failure behavior, and the amount of the target metric lost across those cases. The second quantity caps the result, because a fix cannot recover more than the affected cases currently lose.